`expires_at` is a field on every API key that the Claude Admin API returns, for example in the results of `client.organization.api_keys.list` in the Python SDK. It states when the key expires. A key that has no expiration still includes the field, with the value `null`. It appears alongside `principal`, the identity the key acts as, and `scope`, where the key can work.